`/claude-api managed-agents-secure` was added in Claude Code 2.1.304 on October 19, 2026. It belongs to the `/claude-api` skill, and it compares the settings of a Managed Agents agent with the security guide that Anthropic has published. The comparison changes nothing, so the agent's settings are the same after the command runs as they were before.

```
/claude-api managed-agents-secure
```